The `/remote-control` command is the fix for the Claude Code message `Previous session is unavailable — run /remote-control to start a new one`. It starts a new Remote Control session under the current login, so the local session can be reached again from claude.ai/code or the Claude mobile app. Until you run it, the local session keeps running, only without Remote Control. One side effect depends on timing: if you run `/remote-control` without restarting Claude Code first, Claude Code leaves the conversation's earlier messages out of the new session.

```text
/remote-control
```